**`details.content` and Claude Managed Agents sessions**

`details.content`, the stored request and response in a Safety Cases API (beta) message read, is also where you find the session ID for a message from a session on Anthropic's Claude Managed Agents service. On Claude Platform, read the ID from it as you would from a Transcript file. The read returns a 404 error for some of those sessions' flagged messages. In that case, take the ID from the Transcript file in the workspace's Case bucket.